Disclosure to minors and a disclosure that a chatbot is not human are the two subjects that Anthropic's AI Governance Currency Watch attributes to a Nebraska law signed on April 14, 2026. The watch list, found at `references/currency-watch.md` in the `ai-governance-legal` plugin, reflects status as of May 2026 and sends readers to the NE Legislature to confirm. The law is the Conversational AI Safety Act, numbered LB 525.